**`add_dirs`, `additionalDirectories`, `--add-dir` and `/add-dir`: agent files**

`add_dirs` (Python Agent SDK), `additionalDirectories` (TypeScript Agent SDK), and the CLI's `--add-dir` and `/add-dir` all add directories to a Claude Code session. Claude Code loads the `.claude/agents/` folder from each added directory, so the subagent markdown files there are available. It doesn't watch those folders, though. A new or edited agent file under an added directory is only picked up after a session restart.